**Structure of the improved meal planning prompt**

The improved meal planning prompt from the Claude with Google Cloud's Vertex AI course has three parts: a task statement, four inputs interpolated from `prompt_inputs`, and a numbered `Guidelines:` list at the end.

```
Generate a one-day meal plan for an athlete that meets their dietary restrictions.

- Height: {prompt_inputs["height"]}
- Weight: {prompt_inputs["weight"]}
- Goal: {prompt_inputs["goal"]}
- Dietary restrictions: {prompt_inputs["restrictions"]}

Guidelines:
1. Include accurate daily calorie amount
2. Show protein, fat, and carb amounts
3. Specify when to eat each meal
4. Use only foods that fit restrictions
5. List all portion sizes in grams
6. Keep budget-friendly if mentioned
```

The placeholders in braces supply the athlete's details to Claude.